What a company does, its core value proposition, and which target market and customer segments it serves are the first topics listed for a competitive analysis in the research-agent demo of Anthropic's GitHub repository anthropics/claude-agent-sdk-demos. Company size, funding and key milestones belong to the same group. The demo's `/competitive-analysis` slash command gathers these topics under the first heading of its framework, Company/Product Overview.